# Briefing: SIP Connected Audio scopes in Zoom

**What is covered.** The Zoom plugin for Claude, partner-built and kept in anthropics/knowledge-work-plugins, includes a granular OAuth scope reference, `granular-scopes.md`. Under Zoom Meeting it has a table for SIP Connected Audio. All scopes in that table start with `sip_connected_audio:`, continue with an action and a resource, and finish with `:admin` or `:master`. None is given without a suffix. The five resources are `callout_countries`, `internal_numbers`, `settings`, `trunks` and `numbers`.

**Resources with both suffixes throughout.** Internal numbers support four operations: listing (`sip_connected_audio:read:internal_numbers`), adding (`write:internal_numbers`), updating (`update:internal_numbers`) and deleting (`delete:internal_numbers`). Internal call-out countries support three: `sip_connected_audio:read:callout_countries` to list, `write:callout_countries` to add and `delete:callout_countries` to delete. SIP trunk configuration lives under `settings`, where "Get SIP trunk configuration" needs `sip_connected_audio:read:settings` and "Assign SIP trunk configuration" needs `sip_connected_audio:update:settings`. Each of these appears in `:admin` and `:master` form.

**Where only `:master` is listed.** Five endpoints, all on `trunks` or `numbers`, have a single scope:

```
sip_connected_audio:write:trunks:master     Assign SIP trunks
sip_connected_audio:delete:trunks:master    Delete a SIP trunk
sip_connected_audio:read:numbers:master     List SIP trunk numbers
sip_connected_audio:write:numbers:master    Assign numbers
sip_connected_audio:delete:numbers:master   Delete all numbers
```

**The exception among trunks.** "List SIP trunks" is the one trunk endpoint with a choice of suffix, since `sip_connected_audio:read:trunks` is listed with `:admin` as well as `:master`. The `numbers` resource, by contrast, has no `:admin` scope at all, even for reading, and it is distinct from `internal_numbers`, which has `:admin` forms for all four operations.